**When Claude Code's attribution text ends up in the prompt cache key**

On `api.anthropic.com`, the short block that Claude Code puts at the start of the system prompt (client name, version, conversation fingerprint) is normally removed before processing. It becomes visible to the model, and gets included in the prompt cache key, when a gateway inserts or relocates some other system block in front of it. To prevent both effects, have the gateway relay the `system` array as received, keeping the attribution block in first place.